**Troubleshooting: a Messages API request can't use a tunneled MCP server**

*Symptom.* You installed an MCP tunnel (Claude Platform, research preview) with the Anthropic Helm chart, and a Messages API request or Managed Agent session that references the tunneled server fails.

**Step 1: rebuild the URL from its parts.** The form is `https://<route>.<your-tunnel-domain>/<path>`. The first label is a key under `gateway.config.routes`, and the path is whatever the upstream MCP server serves at. With the sample server's route:

```yaml
gateway:
  config:
    routes:
      echo: http://hello-mcp:9000
```

the URL is `https://echo.<your-tunnel-domain>/mcp`. The hostname uses `echo`, the route key, and not `hello-mcp`. A successful request to such a URL verifies the deployment end to end from Anthropic's side.

**Step 2: read both containers' logs.** The `mcp-tunnel` Deployment runs `mcp-proxy` and `cloudflared`:

```bash
kubectl -n mcp-tunnel logs deploy/mcp-tunnel -c mcp-proxy
kubectl -n mcp-tunnel logs deploy/mcp-tunnel -c cloudflared
```

**Step 3: change proxy settings if the logs point there.** Fields under `gateway.config.*` are passed to the proxy's configuration file. `log_level`, `upstream.allowed_ips` and `upstream.tls` are the usual ones to adjust. Editing `listen_addr`, `tls.cert_file` or `tls.key_file` there changes nothing, because the chart always sets them.

**Step 4: apply the edit.**

```bash
helm upgrade mcp-tunnel \
  oci://us-docker.pkg.dev/anthropic-public-registry/charts/mcp-tunnel \
  --version 2.1.0 \
  -n mcp-tunnel \
  -f values.yaml
```

Keep `--version` on the command so that a newer chart does not arrive unexpectedly in the middle of debugging. Supply a complete `values.yaml` and avoid `--reuse-values`, since Helm's deep merge can silently keep routes that you deleted. Then repeat the request from step 1.